What share of yesterday's end-customer traffic reached Anthropic with a user profile ID? On the Claude API and on Claude Models on Google Cloud (Anthropic managed), you can answer from Anthropic's side. Choose a brief, recent window such as a single day, send `limit=1000` and `group_by[]=user_profile_id`, and omit `time_bucket_width`. The call goes to the usage endpoint of the Usage and Cost Analytics API, a beta API with its own beta header and credentials to send.